**Planning the sprint: what work does adopting a new API version involve?**

*I'm a tech lead scoping tickets. Our ASP.NET app uses the Anthropic C# SDK and we want a more recent Claude API version. Should I write this up as a configuration tweak or a dependency upgrade?*

Write it up as a dependency upgrade, and a major one. In the C# SDK, requests carry the API version that was current when the installed major version shipped, so you reach a newer API version by moving the `Anthropic` NuGet package to a new major version. For API version `2026-10-21`, the target is 13.0.0, the first release that uses it. Link the guide "Migrating to API version 2026-10-21" in the ticket, since it explains how to do that upgrade.